Before a departmental seminar, a postdoc who built a new imaging method worries that the audience will ask what he learned about biology instead of what his method lets others do. The Optimization Function Selection skill in Anthropic's bio-research plugin advises stating the evaluation framework, meaning the standard the work should be judged by, within the first 2 slides. It offers one opening frame per project type:

- Basic science: "The goal of this work is to understand [fundamental process X] in [general system Y]"
- Technology: "We're developing a technology that will enable [critical experiment X] for [community Y]"
- Application: "This invention addresses [problem X] affecting [N] people"

The postdoc's work is a technology, so he would fill in the second frame with his experiment and the community it serves, and place it on slide one or two.